Rakuten connected the agents it built on Anthropic's Claude Managed Agents to three tools: Slack, Microsoft Teams and its own Kanban-style task system. There, users create tasks and assign them to agents, and the workspace and artifacts are shared with colleagues. Yusuke Kaji, Rakuten's General Manager of AI for Business, said that Managed Agents' support for multiple environments let the company create separate workspaces for each of these use cases.